**Troubleshooting Claude for Intune sign-in and installation**

These entries cover Claude for Intune, the managed Claude app for iPhones and iPads that Enterprise plan organizations run with Microsoft Intune.

**An employee can't find their usual sign-in option.** Only Microsoft sign-in exists in Claude for Intune. The employee should use "Continue with Microsoft", since other methods aren't available in this app.

**Employees can't sign in with Microsoft.** Check whether Anthropic has enabled Microsoft sign-in for your organization's email domains, which must happen before employees can sign in. If it hasn't been requested, contact your Anthropic account team or support and list the email domains that employees use to sign in.

**You aren't sure that admin consent was granted.** Sign-in also requires consent from an admin in your Microsoft Entra tenant. Open the Microsoft Entra admin center, go to Enterprise applications, open "Claude for Intune (Public)", and select Permissions. The "Admin consent" tab should list "Microsoft Mobile Application Management". When it doesn't, select "Grant admin consent" on that page.

**An employee is signed out immediately after signing in.** Claude for Intune signs people out when no Intune app-protection policy applies to them. Verify that a policy includes Claude for Intune and that it is assigned to this employee. The policy should exist and cover all users before the first sign-in.

**Company Portal shows "This device needs to be managed before you can install apps."** This message appears on devices enrolled with Apple User Enrollment, where Intune can't install an app that was added as an "iOS store app". Have the employee install the app directly from the App Store, where it is listed as "Claude Intune".